Tomasz owns his engineering firm's Claude organization and has blocked out an hour to hook Claude up to the company's Databricks data. He has no admin rights in Databricks, and he recalls that the workspace only accepts traffic from approved network addresses. He wants to know what to request before he begins.

Claude's Databricks connectors have prerequisites on the Databricks side, and a Databricks workspace admin handles them. First, the admin turns on Managed MCP Servers on the workspace Previews page. Second, if the workspace restricts incoming IP addresses, as this one does, the admin also needs to allow Claude's IP addresses. A workspace without that restriction needs only the first step. Once the admin confirms, Tomasz can go to Organization settings > Connectors in Claude and add each Databricks server as a separate custom connector.